A developer for a boutique hotel group has rewritten a guest-support prompt for Claude a dozen times. It reads well in the text editor, but nobody on the team can say whether it is ready for guests.

Reading will not settle the question. How well a prompt works is hard to know until it has been deployed in a test production setting and put through evaluations. Anthropic's customer support example therefore builds a small application out of three parts: the prompt, the Anthropic SDK, and Streamlit, a Python framework, for the user interface.

The hotel team can do the same in Python 3.10 or later, with a Claude API key set as `ANTHROPIC_API_KEY`:

```bash
pip install anthropic streamlit python-dotenv
```

They wrap the SDK calls in a `ChatBot` class, build the chat interface in `app.py`, start it with `streamlit run app.py`, and evaluate the prompt against their success criteria.